**A `.bak` file beside your Zed keymap**

A file named something like `keymap.json.1a2b3c4d.bak` in the same directory as Zed's `keymap.json` is a backup that Claude Code made before editing the keymap. The copy is created when the keymap already contains bindings but has no Terminal `shift-enter` entry among them. After the backup, the Shift+Enter binding is merged into the original file, with comments and other keybindings preserved. The command responsible is `/terminal-setup`, which leaves the keymap unchanged if the backup can't be made.